Managing feature flags with Unleash and migrating away from GitLab Feature Flags are handled by two separate Claude Code skills: `featureops` for the management work and `migrate-gitlab-flags` for the migration. Both are packaged in a single plugin, together with an Unleash MCP server that backs them. These three items make up the listed contents of the Unleash Feature Flags plugin in the Claude marketplace.